**Systems programmer here. Which compilers and build tools are in the Managed Agents cloud sandbox? I generate Ninja builds with CMake and like to try two compilers.**

Your workflow is covered in a Claude Managed Agents (beta) `cloud` sandbox. For C and C++, both GCC 13 and Clang are pre-installed, and the build tools are make, CMake and Ninja.

Two other compiled languages are ready as well:

| Language | Version | Packages and builds |
| --- | --- | --- |
| C/C++ | GCC 13 and Clang | make, CMake, Ninja |
| Rust | Stable toolchain (rustup) | Cargo |
| Go | 1.27 | Go modules |

The agent can use these without an installation step. The list describes `cloud` environments, which run on Anthropic-managed infrastructure; a self-hosted sandbox runs on yours and has whatever your worker provides.